**Finding the right container on Docker Compose**

A small agency hosts a report-writing agent with self-hosted Claude Managed Agents on Docker Compose. One session looks compromised, and the developer is scrolling through `docker ps` output, guessing which container belongs to it.

A label removes the guesswork. Filtering on `cma-server.session` with the session's ID selects that session's sandbox. After pausing the session's own agent, so that a new sandbox doesn't repeat the tool call, the developer runs:

```bash
docker kill $(docker ps -q \
  --filter label=cma-server.session=sesn_local_011CZkZAtmR3yMPDzynEDxu7)
```

The example ID is replaced with the real one. An empty match means the ID and the Docker host need checking.

Teams that run their own workers stop the container or VM that runs the session's tools. In either setup, two steps remain: force-stopping the session's work item (its entry in the environment's queue) and revoking and replacing credentials that the sandbox could read.